**One interviewer made an offhand remark about a candidate and I'm worried it'll dominate the summary. How do I stop Cowork treating every comment as equal?**

Ask it to weigh the evidence. When you prompt Claude Cowork to synthesize scorecards into a debrief brief, include a request for "which signals are strong versus anecdotal". That phrase forces the brief to weight a pattern that shows up across several scorecards differently from a single interviewer's aside.

Suppose four interviewers note the same strength and only one mentions a concern in passing. The brief then distinguishes the repeated pattern from the lone comment. Judging what that means for the candidate remains the panel's job, since Claude does not make hiring decisions.